**Keep-tail and background compaction have no append-only form**

Keep-tail compaction replaces older turns with a client-side summary and resends the newest turns verbatim. Background compaction builds the summary off the critical path and swaps it in later. On Claude API models with preserved thinking, such as Claude Fable 5.2, each `thinking` block's `signature` records the messages that preceded it, and the API requires a match on replay. Keep-tail fails on the kept turns, whose thinking was produced with the full history present. Background compaction fails likewise for every turn produced above the swap point. Neither scheme has an append-only client-side form without the `compact-2026-09-04` beta.